**Daily and weekly digests compared**

Anthropic's Enterprise Search plugin, published in the GitHub repository anthropics/knowledge-work-plugins, includes a `digest` skill that directs Claude to summarize activity across all of a user's connected sources, such as chat, email and cloud storage. Two flags select the standard time windows, and the skill treats them differently in some respects.

| Question | `--daily` | `--weekly` |
|---|---|---|
| What period does it cover? | Last 24 hours | Last 7 days |
| Is it used when no flag is given? | Yes, it is the default | No |
| Does the skill give a selection rule specific to it? | None is stated | Significance over completeness |
| Are cross-source duplicates merged? | Yes | Yes |

**The default.** A user who asks for a digest without naming a time window gets the daily version, because Claude is instructed to assume `--daily` in that case. Other ranges can be requested with a custom flag, for example `--since Monday` or `--since 2025-01-20`.

**The weekly rule.** For weekly digests, the skill tells Claude to put significance ahead of completeness. Its wording is "highlight what matters, skip noise." A weekly digest is therefore meant to be selective and is not meant to list every piece of activity from the seven days.

**A shared rule.** Deduplication is not tied to either flag. When one event shows up in more than one tool, Claude is told to report it once. The skill's own case is a decision that appears both in chat and in email, which becomes a single entry in the digest.